`headers`, in the Claude API's beta Update a Telemetry Destination request, is a map that the API merges by name into the headers sent with every delivery to the destination's OTLP/HTTP endpoint. Names compare case-insensitively. A string value sets or replaces a header, a `null` value removes it, and headers left out don't change. Any request that sets a header value must also include `endpoint_url`, and the current URL is accepted there.

```json
{
  "endpoint_url": "https://otel.example.com",
  "headers": {"x-collector-token": "new-value", "x-old-header": null}
}
```